Running Claude reliably at consumer scale takes dedicated systems, and Lovable built its own to do so. The company's Cofounder and CTO, Fabian Hedin, explained those systems to an audience at Code with Claude. His talk carried the title "How Lovable vibecodes production software at scale", and it dealt with the platform that non-developers use to ship production software.